Baking skill files into the sandbox image is what the README of the anthropics/claude-quickstarts NVIDIA OpenShell demo recommends for Claude Managed Agents that need skills. Downloading them fails there, since the policy allows no route to the skills API; the worker records the failure in its log and continues without them. Opening a route alone might still fall short, as the skills API was found to refuse the session token. That finding came from another self-hosted sandbox demo in the repository, `docker-memory/`.